**Open block rule for follow-up requests**

An open block, in Claude API streaming with strict tools (`strict: true`), is a `tool_use` block whose call ended before it was complete, so it received no `content_block_stop` event. The rule for it is short: do not send it back in your next request. Its input is cut short, which also makes it unfit for execution. Code that assembles the following request from streamed content therefore needs to track which blocks were left open.